Just-in-time retrieval is a principle of context engineering, and Claude Platform's tool search tool is one instance of it. Applied to tools, the idea means that definitions are not all placed in the context window at the start. A Claude 4.5 or later model searches the catalog when it needs a tool, and only the matching definitions are loaded at that moment.